# Worked example: interpreting three organization activities

Suppose that the `data` array from the Compliance API endpoint `GET /v1/compliance/activities` contains the three records below. The `actor`, ID and timestamp fields are omitted for brevity.

```json
[
  {
    "type": "org_office_agents_otlp_settings_updated",
    "otlp_endpoint_change": "changed",
    "otlp_headers_change": null
  },
  {
    "type": "org_magic_link_second_factor_toggled",
    "enabled": false
  },
  {
    "type": "org_members_exported"
  }
]
```

**First record.** The organization's Office agents OpenTelemetry monitoring export settings were updated. The value `"changed"` means that an endpoint was already saved and a different value replaced it. Had no endpoint existed before, the value would be `"set"`. Removing a saved endpoint yields `"cleared"`, the remaining enum value is `"unspecified"`, and an update that did not modify the endpoint gives null. The record cannot reveal the old or new address, because the endpoint itself is never included. The null `otlp_headers_change` shows that this update neither set nor cleared the export headers. This activity type can also carry the optional `new_otlp_protocol` field, a string or null.

**Second record.** The organization's magic link second factor was toggled. Since `enabled` reports the state after the change, false means that members signing in with SSO are not required to complete a magic link as a second factor.

**Third record.** The organization's members list was exported as CSV. This type defines no fields of its own. A full record holds `type`, `actor`, `id`, `created_at`, `organization_id` and `organization_uuid`, and it does not contain the exported list.